**What telemetry opt-outs remove from API requests**

Farida has `DO_NOT_TRACK` set in her shell profile out of long habit. She wondered whether it changes anything in the requests that Claude Code sends to Anthropic's API, or whether she needs another switch for that.

It does change them. Claude Code 2.1.359 (January 5, 2027) changed requests to Anthropic's API to leave out tool run times and other analytics-only details when any of these environment variables is set:

- `DISABLE_TELEMETRY`
- `DO_NOT_TRACK`
- `CLAUDE_CODE_DISABLE_NONESSENTIAL_TRAFFIC`

One of the three is enough, so Farida's existing `DO_NOT_TRACK` already has this effect on 2.1.359. She can confirm her installed version with `claude --version`.